`'authorize'` is the entry a Zoom App looks for in `supportedApis`, the list returned by `zoomSdk.getSupportedJsApis()` in the Zoom Apps SDK. According to the zoom-apps-sdk skill of the partner-built Zoom plugin for Claude, its presence in that list means In-Client OAuth is available. The example in the skill's running-contexts guide calls `showAuthButton()` only when the `includes` test is true:

```javascript
const { supportedApis } = await zoomSdk.getSupportedJsApis();

if (supportedApis.includes('authorize')) {
  // In-Client OAuth is available
  showAuthButton();
}
```